An existing eval prints grades for a Claude-powered app but saves no transcripts, and a quick fix suggests itself: a second script that replays the prompts and logs the output. That fix is a mistake, because the logged text is a different sample from the one that earned the grade. The transcript has to be captured from the very model call that is scored. `/claude-api hillclimb`, the flow for iterating against a fixed eval, requires this pairing for every case.